`/sandbox` opts you into Claude Code's open-source sandbox runtime. The runtime runs on your machine, supports both file and network isolation, and improves safety while reducing permission prompts. Three modes are available:

- Sandbox BashTool, with auto-allow
- Sandbox BashTool, with regular permissions
- No sandbox

Sandboxing is off by default and may be disabled by your organization's policy.